**Q: My books are in the UK. What is Anthropic's Small Business plugin supposed to do if I start a skill built for US tax?**

Under the plugin's currency and locale rule, a country-specific skill checks the stored `Country` first. On a mismatch it says so in one line, says what it can still do, and stops the country-specific math. The rule's example reads: "The quarterly estimate and 1099 paths are built for US federal tax. Your books are in the UK, so I'll hand your accountant the closed-books packet instead of a US estimate."

Running a US calculation on a non-US business and labelling it an estimate is forbidden, because a wrong tax number with a confident label is the failure the rule exists to prevent.